**Discovering and reading skills through MCP**

A Model Context Protocol (MCP) client that needs to find out which skills are available, then read each skill's instructions along with its supporting files, does so through the official extension named Skills over MCP. Client and server both have to declare support under `extensions` in their capabilities before it is used. The identifier for this extension is `io.modelcontextprotocol/skills`.